**1.36.3-gke.1767000 as the dividing line**

1.36.3-gke.1767000 is the GKE version that decides sequencing when a self-hosted Claude Managed Agents upgrade coincides with the move from Agent Sandbox `v1alpha1` to `v1beta1`.

| Cluster version | Sequence |
| --- | --- |
| Below it | Complete the release upgrade. Move after you're sure that you'll keep the new release. |
| At or above it | Upgrade the server chart. For the sandbox chart, follow the migration path for your GKE version in place of the upgrade guide's `helm upgrade`. |